No cache hit occurs when a Claude Messages API conversation jumps from 15 blocks to 35 and only the newest block carries `cache_control`, even though the first 15 blocks were cached on the previous turn. The backward search uses up its 20 checks at block 16, one short of the entry at block 15. Marking block 15 as well recovers the read, since each breakpoint in Claude prompt caching has its own lookback window.